**Blocking a site's subdomains or all its ports in Claude Code**

To deny web fetches to a site and all of its subdomains, or to be asked about them, write the domain with a dot in front, as in `.example.com`. To cover every port of a host, write `example.com:*`. Claude Code started reading domains this way in release 2.1.359 of January 5, 2027. The change was made to `WebFetch(domain:…)` rules listed under `permissions.ask` or `permissions.deny`, for example:

```
WebFetch(domain:.example.com)
```